**My workload gets a 401 from the Claude API when trading its Idira SWA token. Where do I see why?**

Open the **Authentication events** tab in the Claude Console. It lists your workload's token exchanges through Workload Identity Federation (WIF), the mechanism that swaps the JWT-SVID (a short-lived JWT carrying a SPIFFE ID) issued by Idira Secure Workload Access (SWA) for an Anthropic access token. When an exchange ends in a `401` `authentication_error`, the tab shows the reason, for example `jwt_issuer_mismatch`, `jwt_kid_not_in_jwks`, `match_subject_prefix` or `jwt_lifetime_too_long`. Each reason points to its own fix, so read it before you change any settings.